Members of an online chess club in New York expect a freshly annotated puzzle around 8 PM every night of the year. The developer wonders whether the agent's schedule needs editing when the clocks change.

It doesn't. Scheduled deployments in Claude Managed Agents (beta header `managed-agents-2026-04-01`) create an agent session on each cron firing, and they match the local wall clock literally:

```json
{"type": "cron", "expression": "0 20 * * *", "timezone": "America/New_York"}
```

This schedule fires at 8:00 PM local time under both EST and EDT.

Literal matching has one exception, on the changeover days themselves. A local time that doesn't exist on the spring-forward day, such as 2 AM, is skipped. A local time that occurs twice on the fall-back day fires twice. The 8 PM puzzle is unaffected, but a club job placed at 2 AM would miss a night each spring.